# Timeline of a stress test in the Claude Code Migration Kit

This sequence follows `prompts/03-stress-test.md`, the prompt in Anthropic's kit that tries a migration rulebook on a few real files.

**Selection.** Candidate files are scored by how many risky rulebook sections and gap inventory rows they exercise, since easy files would make the step useless. Scores and file:line proof go in a report under `migration/stress-test/`. Commits are denied in-loop by design, so the commit is queued for the human.

**Round 1.** A bakeoff (one rule-following translation, one native) runs alongside a pilot of the production pipeline. The round closes at the amendment queue. The human sees proposed changes with evidence and the adherence findings, not the translations. Both workspaces are deleted, the report confirms it, and the workflow exits, as CLAUDE.md rule 3 forbids waiting mid-run.

**Gate.** The human applies amendments, which agents may not do, and pastes the prompt again.

**Re-round.** Finding round-1 artifacts in `migration/stress-test/`, the prompt resumes from disk and skips the settings check and file selection. It runs a bakeoff on fresh files weighted toward the changed sections, because the same files would only prove the patch, and a pilot against the amended rules. A section re-amended twice stops the work early for a human decision. Otherwise the round ends with the queue, adherence findings and round-over-round delta. No fan-out starts before sign-off.

**Report and log.** The report ends with a fan-out estimate in wall-clock and active-attention minutes, derived from manifest size and the pilot's per-file timings. One timestamped line is appended to `migration/cost-log.tsv`, which is created with this header if absent:

```
step\ttimestamp\twall_clock_min\ttokens\tsubagents\tmodel
```

Values are plain and tab-separated, carry no `key=` prefixes, and read `unknown` where unavailable.